**Q: Aren't MCP prompts pointless? I can just tell Claude "reformat the report.pdf in markdown" and it works.**

That request does work, and it produces decent results. Users can ask Claude to handle most tasks directly, with no prompt defined on the Model Context Protocol (MCP) server. The case for server prompts, which are pre-built instruction templates, is quality. A one-line request leaves edge cases and conventions unstated, while a specialized prompt that has been thoroughly tested covers those edge cases and follows best practices. The same task run through such a prompt gives much better results. So an MCP prompt earns its place when it does a job noticeably better than the sentence a user would have typed.